**Decision guide: connecting and triggering a Claude Managed Agent**

The launch-your-agent skill for Claude Code chooses Claude Managed Agents primitives from what a founder says about the job. The questions below cover the choices that link an agent to outside systems and to a clock.

**Does the agent read something behind a login?** Use MCP servers, listed in `mcp_servers[]`, together with a vault that holds the credentials. The vault comes from `POST /v1/vaults` plus `/credentials`, and `vault_ids` are supplied when the session or deployment is created. If people reach the agent through the founder's own product, the skill points to a vault-per-user pattern.

**Must the agent trigger something in the founder's product?** Use a custom tool. It is an entry in `tools[]` with `type: custom`, declared during agent creation, and its result comes back through the `user.custom_tool_result` event.

**When does the agent run?**
- On demand: start a session.
- On a recurring schedule: create a scheduled deployment, which runs on cron. The skill writes `deployment.json`, calls `POST /v1/deployments` and tests it with a manual `/run`.
- When the founder's app decides: the app triggers the run.

**Is the run event-driven, or does it need unattended monitoring?** The skill's primitive map records webhooks, to which the founder's backend subscribes, as a NEXT-DIRECTIONS entry.

**Will memory grow messy?** Dreams get a NEXT-DIRECTIONS entry too.

**Has the founder named compliance or residency needs?** A self-hosted sandbox is handled the same way.

The last three answers are deferred in the skill's sense. They show up in the Next-directions column of the overview page, and no API call is made for them that day.